`external_key_id` is the argument that attaches a customer-managed encryption key (CMEK) external key to a workspace in the Claude Admin API. It is passed to the workspace `update` method, together with the ID of the workspace. In the Python SDK:

```python
client.beta.organization.workspaces.update("<workspace-id>", external_key_id="ekey_...")
```

The value is the external key's ID, shown above with its `ekey_` prefix.